The deployment-orchestrator agent, an example in Anthropic's sample `enterprise-devops` plugin for Claude Code, sends updates via Slack and PagerDuty. Its Slack snippet loads `SlackClient` from the plugin's `lib/integrations/slack` module using `${CLAUDE_PLUGIN_ROOT}`, the variable for portable plugin paths. It then calls `notify` with a channel, a message and the deployment plan as `metadata`:

```javascript
const { SlackClient } = require('${CLAUDE_PLUGIN_ROOT}/lib/integrations/slack')
await SlackClient.notify({
  channel: '#deployments',
  message: 'Deployment started',
  metadata: deploymentPlan
})
```